**Handing over a tool partway through**

Rafael's bookkeeping assistant chats for many turns before a customer asks for calculations. He currently starts a new conversation with a different tool list at that point.

The beta Claude Messages API (`POST /v1/messages`) has a `tool_addition` block, a mid-conversation directive that offers a tool to the model from that point onward. Under the `inline-tools-2026-09-15` beta, its `tool` can be a `tool_definition` object whose `definition` is the same object a `tools` entry holds (`BetaToolUnion`). The bash tools, the code execution tools and the browser toolset are among the accepted kinds:

```json
{
  "type": "tool_addition",
  "tool": {
    "type": "tool_definition",
    "definition": {"type": "code_execution_20260521", "name": "code_execution"}
  }
}
```

Such entries can also appear in `tool_changes` on a compaction block, which summarizes earlier context. Rafael sends those back unchanged with the block. An `mcp_toolset` definition additionally requires `mcp-client-2026-09-15` or a later MCP beta.